`bill_to`, set within the `billing_policy` field of a Claude API request body, selects the payer in Linked billing (beta):

| Request body | Who pays |
| --- | --- |
| `bill_to` is `user_profile` | The customer |
| `bill_to` is `self` | The developer |
| No `billing_policy` | The developer |

The customer is identified separately. Each request that the operator service account (the app's non-human account in the developer's organization) sends for a linked customer names that customer's user profile in the `anthropic-user-profile-id` header. Requests that send `billing_policy` need the beta header `user-profiles-billing-2026-10-01`.